**I stumbled on something called the Research Desk in Anthropic's cwc-workshops repo. I assume it's an actively maintained project I can send pull requests to?**

No. The Research Desk in the GitHub repository anthropics/cwc-workshops is workshop sample code, and its README says it is not maintained and not accepting contributions. It is a hands-on SEC agents workshop built on Claude Managed Agents. Attendees build an equity research desk whose agents read SEC filings using `edgartools`, a Python package for the SEC's EDGAR data, and the desk sits behind a web console that is self-hosted. You can work through it as a learning exercise, but contributions to it won't be taken.